"Building Products on Claude Opus 4.7," Anthropic's on-demand webinar with Solve Intelligence and Blitzy, lists "Prompting in production" among its topics. That part of the session combines two perspectives. One is practical prompting guidance from Anthropic, and the other is an account of how the Solve Intelligence and Blitzy teams think about prompting strategy at scale.